**Q: I talk to Claude about my industry all the time. The regulatory-legal setup will just pull my sector and regulators from my chat history, won't it?**

No. The cold-start-interview skill in Anthropic's regulatory-legal plugin (in the claude-for-legal repository) builds a fresh professional profile from your answers only. It instructs Claude not to read your personal Claude history, your other conversations or the CLAUDE.md file in your home directory.

Earlier parts of the same conversation are handled differently. If you mentioned something relevant there, such as a regulator or your sector, Claude is to ask you before using it. The governing rule is that nothing gets folded into the configuration unless you type it or approve it.